Tom, a platform engineer at a game studio, listed his models in Claude Desktop's configuration so that the app would stop asking his gateway for a model list. His gateway logs still show requests to `/v1/models`. His list holds two full model IDs and the short name `sonnet`.

The short name is the cause. In Claude Desktop on third-party (3P), `inferenceModels` is the explicit model list for an LLM gateway, and `sonnet` on its own is a bare tier alias: it names a tier, not a specific model. The app can't resolve such an alias without discovery, so a single one in the list keeps the `/v1/models` call on.

Tom replaces `sonnet` with the full model ID that his gateway accepts. With every entry a full ID, and `modelDiscoveryEnabled` not set to `true`, the app skips the call.